`TurnOnAllAICompanions()` is the `IMeetingAICompanionController` method that turns on all Zoom AI Companion features in the Zoom Meeting SDK for Windows. It takes no arguments. The partner-built Zoom plugin in Anthropic's knowledge-work-plugins repository guards the call with two nested conditions on the same controller: `IsTurnOnAllAICompanionsSupported()` on the outside and `CanTurnOnAllAICompanions()` on the inside.

```cpp
if (aiCtrl->IsTurnOnAllAICompanionsSupported()) {
    // Can turn on all AI features
    if (aiCtrl->CanTurnOnAllAICompanions()) {
        aiCtrl->TurnOnAllAICompanions();
    }
}
```